Two lawyers share an office suite. One brings claims for clients, the other responds to them, and each wants risk discussed in familiar words. In the litigation-legal plugin from anthropics/claude-for-legal, the `cold-start-interview` skill lets the user's side set the calibration vocabulary. For plaintiff work the terms are asserting, case value, contingency and SOL cliff, where SOL means statute of limitations. For defense work they are responding, exposure, reserves where applicable and insurance tender. Each lawyer picks a side in Part 0, the interview's first step, and gets the matching terms. A third lawyer down the hall who works on either side would choose both/varies, which captures a default and lets the per-matter skills re-ask.